`determination_made_at` is the timestamp that the `root-cause-capa` skill in Anthropic's Claude for Manufacturing plugin has Claude stamp whenever it emits the supplier-caused flag, the signal that purchased material is the leading candidate cause of a defect. Claude also explains the field in one line: "determination_made_at is the middle timestamp of Chain 5's escape-to-RFQ metric; it cannot be reconstructed afterwards." Chain 5 is the plugin's sourcing workflow, and RFQ stands for request for quote. The stamp divides investigation time from the sourcing handoff, and without it both collapse into one number.